The QuickBooks report traps file in Anthropic's Small Business plugin includes a sanity check to run before any margin figure is published. Two signs show that the profit-and-loss summary trap fired, the one in which the summary reports expenses as zero. One sign is a gross margin of exactly 100%, and the other is a business showing zero expenses against real revenue. In either case the skill recomputes the figure from the report rows rather than reporting it.